**Git as a Claude Code dependency**

Git is optional for Claude Code, but two features set a minimum version. The `claude plugin eval` command requires git 2.31 or later if git is installed. Uploading a local repository to a cloud session from macOS, Linux or WSL (Windows Subsystem for Linux) needs git 2.31 or later as well. To see which version is on the machine, run:

```bash
git --version
```